**My helper copies the request's `thinking` object into every fallback entry, and now I get a 400. Fix?**

```text
fallbacks.{index}.thinking: `thinking.type` "between_tools" cannot be set on a fallback entry; set it on the top-level `thinking` instead
```

The copy breaks because of the type it carries. With server-side fallback on the Claude API (beta header `server-side-fallback-2026-07-01`), an entry in the `fallbacks` list may have its own `thinking` field, but that field's type can't be `between_tools`.

Choose one of two repairs. Set `between_tools` on the request's top-level `thinking` and stop copying it into entries, or give each entry a `thinking` of some other type. Either removes the cause of this `invalid_request_error`.